"How Anthropic works with Claude Tag in Slack", an on-demand Anthropic webinar about @Claude in Slack, covers the channels and workflows that Anthropic teams use every day across engineering, data science, and GTM. It also addresses what Claude can and can't see, and it does this through a deep dive into two topics: permissions and the agent-identity model.